`created_by` is a field on every memory version in Claude Managed Agents memory stores, which are in public beta. A memory version is the immutable snapshot written when a stored text file changes, and `created_by` holds an actor object whose `type` is `session_actor`, `api_actor`, or `user_actor`. Once a version has been redacted, meaning its content has been scrubbed, it carries two more fields: `redacted_at` and `redacted_by`.